**A colleague told me the Glean connector for Claude only searches documents, so it's useless for our engineers who need the wiki and the codebase. Is that right?**

No, that is narrower than what Glean's Claude marketplace listing describes. According to the listing, the connector lets Claude search across all of an organization's connected data sources, and it names documents, wikis and code repositories as examples, followed by "and more." Documents are one kind of source among several. The condition to note is the word "connected": the claim covers the data sources that the organization has connected. Among the connector's listed tools are `search` and `code_search`, the second of which points at code by its name.